# Questions and answers: skills, location and web fetch in Claude Managed Agents

**How is a skill specified for an agent in Claude Managed Agents?**
The beta Agents API uses `BetaManagedAgentsSkillParams`, which describes a skill to load in the session container.

**Are there different kinds of skill?**
There are two. An Anthropic skill is given as `BetaManagedAgentsAnthropicSkillParams`, and a custom skill is given as `BetaManagedAgentsCustomSkillParams`.

**Which type helps localize search results?**
That is the job of the `BetaManagedAgentsUserLocation` object. The location that it gives for the user is approximate, and it exists for search result localization.

**What decides whether a URL found in a tool's result may be fetched?**
The web fetch URL source tool filter does. Its type is `BetaManagedAgentsWebFetchURLSourceToolFilterParams`, and it determines which tools' results contribute URLs that may be fetched.

**Which values does that filter accept?**
It takes either a string or an object. Only two strings are valid, "all" and "none". The object form has four possible types: "all", "none", "only" and "except". Since "only" and "except" have no string version, they must be sent as objects. An object of the first type looks like this:

```json
{"type": "all"}
```

**Does a response repeat the string that was sent?**
No. Responses use the object form of the filter, so code that reads a response from the Agents API should expect an object and check its `type`, even when the request supplied a plain string.